Wei, a developer whose startup uses the Anthropic API and Claude for Work, is writing an internal FAQ. His draft says, "Anthropic estimates our location from IP addresses." A teammate asks how closely, and whether that holds for every purpose.

The answer depends on which of two uses is meant on Anthropic's commercial products:

- Optional use for Claude features like web search: the location is at the city/region level and is determined from the IP address. Administrators and team members can disable it.
- Mandatory use for security and anti-abuse: the location is at the country/region level and is inferred from the IP address and other signals. It cannot be toggled off.

Wei splits his sentence into these two entries and adds that both are coarse-grained, since Anthropic currently does not collect precise location such as GPS-based data.